Anthropic released Claude Opus 4.6 on February 5, 2026, and the model now carries the lifecycle status Active (legacy). Both words in that label matter. Active means that developers can still call the model, and legacy marks it as an older release, with Claude Opus 5.6 as the current Opus model. Anthropic advises anyone who uses Claude Opus 4.6 to consider migrating to Claude Opus 5.6.